**A mentoring conversation about the first week of Claude Opus 4.6**

**Junior engineer:** I inherited an agent written for Claude Opus 4.6 in February 2026. What was this model meant for?

**Senior engineer:** Anthropic launched it on February 5, 2026 for complex agentic tasks and long-horizon work. Read the thinking setting first. The recommendation for Claude Opus 4.6 was adaptive thinking, which looks like this inside the request:

```json
{
  "thinking": {"type": "adaptive"}
}
```

Manual thinking, meaning `type: "enabled"` with `budget_tokens`, was deprecated for that model.

**Junior:** An older helper function writes the opening words of the assistant's reply.

**Senior:** That is prefilling, and Claude Opus 4.6 does not support prefilling assistant messages. The helper can't be used with this model.

**Junior:** The runs are very long. Was there server-side help?

**Senior:** The compaction API launched in beta on the same day as the model and was available on Claude Opus 4.6. It summarizes context on the server, for effectively infinite conversations.

**Junior:** A comment mentions `speed`.

**Senior:** That parameter belongs to fast mode, which came two days later, on February 7, 2026, as a research preview for Claude Opus 4.6. Output token generation was up to 2.5x as fast at premium pricing, and access at launch went through a waitlist.

**Junior:** And `inference_geo`?

**Senior:** It specifies where model inference runs. It came with the data residency controls of February 5, 2026, which priced US-only inference at 1.1x for models released after February 1, 2026.